**Forty-message agent transcript, several `prefix_binding_mismatch` entries from Claude. How far back must I search, and against what baseline?**

Only as far as the first entry's `path` in `input_transformations` (the array returned with the `thinking-binding-controls-2026-08-01` beta header). That reason means the content before a thinking block changed. Compare the request's `system`, `tools`, and `messages` up to that location with the conversation as it stood when the block was produced. When the entries cover every thinking block, begin with `system` and `tools`.

Lacking request logs for the baseline, resend the request with `thinking.block_binding.prefix_mismatch_behavior` set to `"error"`. The 400 error can include a sentence that says what differs. It isn't always present and its wording can change, so read it yourself and don't match on it in code.